# Resend, reopen or start over: a decision guide for the Chat SDK × Claude Managed Agents quickstart

The Chat SDK × Claude Managed Agents quickstart (`managed-agents/chat-sdk` in anthropics/claude-quickstarts) runs a research analyst in a browser chat, with one Managed Agents session per conversation. When a turn goes wrong, the symptom decides which of three actions is correct.

**Reopen the chat from the sidebar** when the work carries on server-side:

- "I lost my connection mid-research, but the work continues on the server" means the Anthropic event stream dropped mid-turn. Do not resend, because that queues a duplicate research run. Reopen once the turn finishes.
- An acknowledgment followed by a network error in place of the brief means something between browser and server reaped the long-lived response. The turn completed on the server. Hit the server directly or raise the proxy's idle timeout.

**Send the message again** on `Research run stopped early (retries_exhausted)`. The model or sandbox hit repeated errors, commonly model overload, and the `session.error` lines in the server log name the cause. This failure is transient.

**Start a new chat** when the conversation cannot continue:

- "This session has ended on the server" means the session was archived, deleted or terminated, or `.env` now points at a different agent. The old transcript remains in the Console.
- "The agent asked for an approval this bridge doesn't handle" means the agent config gained an `always_ask` tool or a custom tool. The bridge, the code linking chat to session, has no approval surface, so the session stays parked. First switch to `always_allow` or build the `user.tool_confirmation` round-trip; the stuck conversation stays stuck.

A 404 from `/api/history` for a session visible in the Console is the `ownedSession` check rejecting it, because it is archived or its agent differs from `CLAUDE_AGENT_ID`.